**Q: Can the Claude Security plugin fix what it finds, or does it only report?**

It can produce fixes through its Suggest Patches option. In the Claude Security plugin for Claude Code, Suggest Patches takes confirmed findings and turns them into patches. An adversarial panel reviews each patch. The output is a `.patch` file, which Claude can apply and then open a pull request with. To use it, run `/claude-security` and choose Suggest Patches. The other two options, Scan Codebase and Scan Changes, handle the scanning side of the plugin, which is in beta.